Anthropic's dcf-model skill, in the model-builder plugin of its financial-services repository, weights equity and debt by their share of enterprise value and then blends their costs into the weighted average cost of capital (WACC). Equity is taken at market value, and debt is taken net of cash. The skill gives Claude these formulas:

```
Market Value Equity = Current Stock Price × Shares Outstanding
Net Debt = Total Debt - Cash & Equivalents
Enterprise Value = Market Cap + Net Debt

Equity Weight = Market Cap / Enterprise Value
Debt Weight = Net Debt / Enterprise Value

WACC = (Cost of Equity × Equity Weight) + (After-Tax Cost of Debt × Debt Weight)
```